An invoicing tool's developer adds the company's connector from its listing, clicks **Continue with Claude**, and the connection breaks. Real customers can reach the same dialog box, so the developer wants it hidden until the bug is fixed.

This dialog box comes from sign-up from your connector, part of signing in with Claude (a Beta Service). When the test from the listing fails, the step to take is asking Anthropic support to turn the dialog box off while the cause is fixed. Turning it off takes about 2 hours.

A later run as a new user needs a clean state. The developer does three things first:

1. Removes the connector from Claude.
2. Deletes the test account in the invoicing product.
3. Logs out of the product.